Statutes and rules cited in the Illinois deadline bands of the Claude for Law School Clinics plugin still need verification unless someone has swapped in a better-grounded source. Two kinds of replacement count: a connector-retrieved source or a supervisor-provided one. Any citation in `legal-clinic/references/plausibility-bands/IL.md`, in Anthropic's claude-for-legal repository, that has not been replaced this way is treated as `[model knowledge — verify]`.